Every tool-using Claude API application needs something to keep the exchange going: receive Claude's tool calls, return results, and continue the conversation. That cycle is the agentic loop. Errors also have to be wrapped, and type safety is worth having around tool code. Rather than building these three pieces, a developer can have them handled automatically by the SDK abstraction called the tool runner.